**Q: One of our admins moved a Claude Code session around in our self-hosted runner queue. Does that show up anywhere we can query?**

Yes. The Compliance API activity feed (`GET /v1/compliance/activities`) records it as a `claude_code_runner_pool_session_queue_updated` activity. That type covers an admin changing a session's position in the queue of its self-hosted runner pool in one of three ways: requeuing it onto a different runner, dismissing it from the queue, or re-admitting it for another runner provisioning attempt. Read the `action` field to see which one happened. Its value is `"requeued"`, `"dismissed"`, `"provisioning_retried"` or `"unspecified"`. To list only these events, filter by type:

```
GET /v1/compliance/activities?activity_types[]=claude_code_runner_pool_session_queue_updated
```